A first draft of an email may miss what its author intended. Feedback in chat, edits and another preview are the three steps for correcting it, and a user can repeat them until satisfied with the email. This is how refinement works in the Constant Contact app for Claude, as its marketplace listing describes it.